Three confirmations stand between a reviewed Skill and production: it triggers accurately, its output is of good quality, and nothing in the active Skill set has regressed. Gathering that evidence takes one evaluation with the Skill as the only one loaded for Claude and another with it next to the Skills already in use. This pair of runs forms the test stage of Agent Skills lifecycle management.